**Checking a prompt against many inputs**

To find out how well a prompt works across many inputs, a developer can fill its placeholder with one test question after another, such as "What's 2+2?", collect what Claude answers, such as "2 + 2 = 4", and have a grader score every question and answer pair. Dataset first, then merging with the template, then the call to Claude, then grading: that sequence is the basic prompt evaluation pipeline taught in Claude Academy's course "Claude with Amazon Bedrock".